**Action names for external keys**

*Need add, view and remove on `/v1/organizations/external_keys`, Claude Platform on AWS. Exact names, please.*

The add and remove routes use the verbs `Register` and `Disable`. All names take the `aws-external-anthropic` IAM prefix:

```text
POST   /v1/organizations/external_keys       RegisterKey
GET    /v1/organizations/external_keys       ListKeys
GET    /v1/organizations/external_keys/{id}  GetKey
DELETE /v1/organizations/external_keys/{id}  DisableKey
```

Adding an external key requires `RegisterKey`, and the `DELETE` route requires `DisableKey` even though the HTTP method suggests a `Delete` action. Viewing splits in two: `ListKeys` covers the collection and `GetKey` covers one key. If you also edit keys with `POST /v1/organizations/external_keys/{id}`, add `UpdateKey`. CloudTrail classifies external key actions as Management events, its category for control-plane operations.